**Suggested tasks in the Claude Desktop Code tab**

A suggested task is a piece of work that Claude proposes in the chat of a session in the Code tab, which is Claude Code inside the Claude Desktop app. A session is one conversation with its own chat history. Claude makes the suggestion when it notices something worth fixing outside what you're working on. If you want the work done, you decide where it runs: in a separate session or in the one you already have open.